A small software company runs a product demo on Zoom every month. Its operations lead, Mei, wants a script to schedule each webinar, edit or cancel it, produce invitation links and control the stream.

All of those actions fall under the webinar write scopes in Zoom's classic OAuth model, where a scope is a named permission given to an app. The Zoom plugin's reference in Anthropic's knowledge-work-plugins repository lists these APIs under both `webinar:write` and `webinar:write:admin`: Create a webinar, Update a webinar, Delete a webinar, Update webinar status, Create a webinar template and Create webinar's invite links. For the live side, the two scopes cover Update a live stream, Update live stream status and Delete a live webinar message.

Mei chooses by reach. `webinar:write` is "View and manage your webinars", while `webinar:write:admin` is "View and manage all user Webinars".